An engineering director is drafting next year's capacity plan and is unsure whether to pencil in a steady, gradual improvement from AI tools or something more abrupt. Anthropic's 2026 Agentic Coding Trends Report predicts the more abrupt pattern. It names three multipliers that drive acceleration in software development: agent capabilities, orchestration improvements, and better use of human experience. The report expects these to compound into step-function improvements, which are jumps to a new level, rather than linear gains. Its reasoning is that each multiplier enables the others. For the director's plan, this suggests looking at all three together: what the agents can do, how their work is orchestrated, and how her engineers' experience is applied. The claim is a forecast under Trend 6 of the report.